**Q: We're rolling out Claude Code on a self-serve Enterprise plan. What's the usage cap on each seat, so I can warn the heavy users?**

There isn't one. Self-serve Enterprise is a usage-based Enterprise plan, and usage-based Enterprise plans have no per-seat usage limits. Usage is based on consumption and billed at API rates, so what heavy use affects is the bill, not a per-seat allowance that runs out. You may be thinking of Team plans and seat-based Enterprise plans, which do have included usage limits. Those plans offer a setting called extra usage, which lets members keep working with Claude and Claude Code after they reach their limits.